**Which plugins the Plugins API can manage**

In a Claude Enterprise organization, the plugins manageable by API are those whose access is governed by installation settings, the settings that say who can use them. Uploads and deletions are unavailable for any of them sitting in a marketplace (plugin container) synchronized from a Git repository. These are organization-owned plugins, identified by `organization` in `owner.type`. The Python SDK lists them as follows:

```python
client = anthropic.Anthropic()

plugins = client.organization.plugins.list(owner_type="organization", limit=20)

for plugin in plugins:
    print(f"{plugin.id}: {plugin.name}")
```